Pointing a new plugin at a member's personal marketplace is refused with `403`, while naming a marketplace that does not belong to your Claude Enterprise organization produces `404`. Both concern the `marketplace_id` field, and valid IDs for fixing the `404` come from `GET /v1/organizations/plugin_marketplaces`. Problems with the content are reported differently: a body larger than 200 MB gets `413`, and a breach of the upload requirements gets `400`. These responses come from the Plugins API create endpoint, `POST /v1/organizations/plugins`.